**Why Claude Tag threads stay at standard speed after fast mode is allowed**

An Owner has allowed fast mode, yet Claude Tag (Claude in Slack) answers new threads at the usual pace. That is expected: standard speed is the starting point for every session, and a channel can't be configured to begin its sessions in fast mode. The faster, costlier output is switched on thread by thread. Whoever can message Claude in that channel does it by posting this in the thread:

```
@Claude !fast
```